# NCDs, LCDs, Articles and MEDCAC Meetings Compared

The CMS Coverage MCP connector, as documented for the Prior Authorization Review Skill in Anthropic's anthropics/healthcare repository, has a dedicated search tool for each of four kinds of Medicare material. They differ in scope, and only two of them have a listed companion tool for full details.

| Material | What it is | Search tool | Details tool |
|---|---|---|---|
| National Coverage Determination (NCD) | National-level Medicare policy that applies uniformly across all states | `cms_search_ncds` | None listed |
| Local Coverage Determination (LCD) | Regional policy from a Medicare Administrative Contractor | `cms_search_lcds` | `cms_lcd_details` |
| Article | Billing and coding guidance related to LCDs | `cms_search_articles` | `cms_article_details` |
| MEDCAC meeting | Meeting of the Medicare Evidence Development & Coverage Advisory Committee | `cms_search_medcac` | None listed |

Geography is the main dividing line between the two kinds of determination. An NCD reads the same in every state, while an LCD is regional, and `cms_search_lcds` can be filtered by state or by contractor.

The two details tools return different contents. From `cms_lcd_details` a reviewer gets the policy text, HCPC codes, ICD-10 codes and related documents. From `cms_article_details` the reviewer gets the complete article details with codes, modifiers, bill types and revenue codes.

MEDCAC material is of another kind, since `cms_search_medcac` searches the meetings of an advisory committee.